**Our users work far from UTC, and the dates in their requests through the local Microsoft 365 connector for Claude Desktop seem to follow UTC. Can it use their local time?**

Yes, add the optional scope `MailboxSettings.Read`. It lets the connector read the user's mailbox time zone, so that dates in requests follow the user's local time rather than UTC. The scope isn't part of the standard read set, which means that a connector with no `scope` field doesn't request it.

List it in the `scope` field of the connector's `managedMcpServers` entry, shown as **Access** in the admin console and the in-app configuration window. Include the standard scopes that you want to keep, such as `Calendars.Read` and `Mail.Read`, and make sure that `MailboxSettings.Read` is also consented on the app registration.